**Can I set mention-only replies once for an entire Slack workspace through the Claude Tag API?**

No. `reply_mode`, the setting that controls when Claude replies, is the one channel setting that a workspace doesn't take. In the Claude Tag API, which is in beta for Claude Enterprise organizations, a workspace accepts all the others through `POST /slack_workspaces/{id}`: `enabled`, `instructions`, `model`, `environment_id` and `guest_policy`. Its channels inherit those values.

For reply behavior, update each channel with `POST /slack_channels/{id}` and a body such as:

```json
{"settings": {"reply_mode": {"type": "mention_only"}}}
```

The other `reply_mode` types are `automatic`, `always_awake` and `thread`. You can't clear `reply_mode` with `null`, so send `{"type": "automatic"}` instead. Some values aren't available in every channel or organization.